For Shopify theme work that involves the Liquid language, CSS/JS/HTML code and accessibility, the Claude marketplace lists a single plugin that addresses all three areas. Accessibility is handled through WCAG patterns, the CSS, JS and HTML side through coding standards, and Liquid through the fundamentals of the language. That plugin is named Liquid Skills, and its marketplace page is claude.com/marketplace/plugins/liquid-skills.